Stefan reviews third-party Claude Code plugins for his team. He tests each one with a narrow permission list and has assumed that nothing outside the list can ever be approved:

```bash
claude plugin eval . --allow-tools "Bash(npm test *)"
```

One exception affects that assumption. During `claude plugin eval` (Claude Code v2.1.269 or later), a mod contained in the plugin can allow a tool call that goes beyond what `--allow-tools` granted. Such a call is allowed unless Claude Code's built-in guard blocks it.

For a plugin that includes a mod, the grant on the command line is therefore not the full account of which calls may be allowed. Stefan adds a step to his review: he checks whether the plugin contains a mod before relying on the grant as the limit.